# Why signature checks need the original bytes: verifying Managed Agents deliveries

A message authentication code (MAC) is computed over bytes, not over meaning. Two JSON documents with the same fields can be different byte sequences, and then their MACs differ. This matters for Claude Managed Agents webhooks, the state-change notifications that Anthropic POSTs to your endpoint, because every one of them is HMAC-signed.

Web frameworks make it easy to lose the original bytes. Flask's `.get_json()` and Express's `.json()` lead to JSON that has been re-serialized, the bytes change, and the MAC breaks. The verifier must be given the raw request body.

Headers deserve the same care. A delivery includes `webhook-id`, `webhook-timestamp` and `webhook-signature`, and they should reach the verifier untouched. Code that looks for a lone `X-Webhook-Signature` header is checking a format that these deliveries do not use.

The verifier is the SDK's `client.beta.webhooks.unwrap()`. It confirms the signature, refuses payloads older than roughly 5 minutes, and hands back the parsed event. With the Anthropic Python SDK and Flask:

```python
@app.route("/webhook", methods=["POST"])
def webhook():
    try:
        event = client.beta.webhooks.unwrap(
            request.get_data(as_text=True),
            headers=dict(request.headers),
        )
    except Exception:
        return "invalid signature", 400

    handle(event)  # your own logic
    return "", 204
```

Here `app` is a Flask application and `client` is an `anthropic.Anthropic()` instance. `request.get_data(as_text=True)` supplies the unparsed body, and `dict(request.headers)` forwards the headers as they came. A failure raises, and the route answers 400; a handled event gets 204. Since the method returns a parsed event, the route has no reason to parse the JSON first. In another language, find that SDK's `beta.webhooks.unwrap` binding rather than writing verification yourself.